Swapping out a connect token or certificate authority (CA) on an MCP tunnel in Claude Enterprise happens in two stages. First the replacement goes live, which works because a tunnel accepts several tokens and CAs side by side. Afterward an Owner or Primary Owner visits https://claude.ai/admin-settings/tunnels (**Organization settings > Tunnels** in claude.ai), opens the tunnel, finds the old credential's three-dot menu and selects **Revoke**.